A quick script reports that the marker "PLAN:" appears in every one of the saved runs of a Claude-powered warehouse-restocking planner. The developer concludes that Claude follows the planning instruction without fail and budgets for it accordingly.

The number is inflated because each saved transcript also contains the prompt, and the prompt itself spells out the marker. When counting how often Claude engages with an instruction, subtract the prompt's own occurrences of each marker. Without that correction, static prompt text masquerades as engagement by the model.

Suppose the prompt mentions "PLAN:" twice and a transcript contains it twice. The corrected count for that run is zero, so Claude wrote no plan. Only corrected counts should guide trimming: a near-zero result means the text is being ignored, and removing it will not cut cost while it is cached.